Work that repeats at every month-end close, variance commentary for instance, benefits from having its instructions, memory and scheduled runs kept together with the files Claude Cowork uses. The way to keep all three tied to the folder holding the actuals, budget and related files is to create a Cowork project from that working folder.